**Python: daily token totals for one Claude Platform workspace?**

*I need tokens per day for a single workspace over one week. Anthropic Python SDK. Snippet, please.*

Call the Usage and Cost Analytics API through `client.beta.organization.analytics.usage.list`, which sits in the SDK's `beta` namespace:

```python
import anthropic

client = anthropic.Anthropic()

rows = client.beta.organization.analytics.usage.list(
    starting_at="2026-09-01T00:00:00Z",
    ending_at="2026-09-08T00:00:00Z",
    time_bucket_width="1d",
    workspace_ids=["wrkspc_01JwQvzr7rXLA5AGx3HKfFUJ"],
    group_by=["workspace_id"],
)

for row in rows:
    print(f"{row.starting_at} {row.group.workspace_id}: {row.usage.total_tokens}")
```

Setting `time_bucket_width="1d"` gives daily buckets, `workspace_ids` selects the workspace, and `group_by=["workspace_id"]` groups the results by workspace. On each row, `row.starting_at` is the bucket's start, `row.group.workspace_id` is the workspace, and `row.usage.total_tokens` is the token total. Substitute your own dates and `wrkspc_` ID.